After a successful rename of External Storage in the Claude API, a 200 response can look like this:

```json
{
  "id": "estrg_01SDCCSbTxrXDpWc1phhtcfK",
  "created_at": "2024-10-30T23:58:27.427722Z",
  "display_name": "display_name",
  "provider_config": {
    "account_id": "111122223333",
    "bucket_name": "acme-safety-retention",
    "region": "us-east-1",
    "type": "aws"
  },
  "setup_template_version": "2",
  "status": {
    "type": "pending_configuration"
  },
  "type": "external_storage",
  "updated_at": "2024-10-30T23:58:27.427722Z",
  "user_profile_id": "uprof_01SDCCSbTxrXDpWc1phhtcfK"
}
```

The body describes the storage as a whole, with its ID, timestamps, provider details and status alongside the name. It is the `BetaExternalStorage` object that the beta Update External Storage endpoint returns.